Legacy ZDR is the one exception to the zero data retention (ZDR) status of Claude Managed Agents (beta), and it applies to self-hosted Managed Agents. Outside that case, Managed Agents, session threads included, is not eligible for ZDR. Sessions are stateful resources whose transcripts persist until you delete them. This data handling status applies to the `/v1/agents`, `/v1/sessions`, and `/v1/environments` endpoints.